Revolut X is a plugin listed in the Claude marketplace on claude.com, where its tagline reads "Manage your crypto portfolio". According to the listing, it helps Claude look up information for the signed-in user: that person's exchange balances and their orders, both working and finished. Claude can also use the plugin to inspect a single order together with that order's fills.